**Design note: transcript lifetime in a Claude Managed Agents service**

**Context.** Our internal build assistant runs on Claude Managed Agents through the Claude API. It uses the agent toolset, the built-in tools such as `bash`, `read` and `grep` that Claude operates within a session. The toolset carries beta status whichever model we select.

**State.** Sessions are stateful resources. A transcript does not go away when the agent finishes its task; it persists until we delete it. We will treat deletion as a step our service owns and will keep track of the sessions we create so that cleanup can find them.

**Eligibility, recorded for future teams.** The assistant has no special compliance requirement, but others may reuse this design, so we note the platform's terms.

* Zero data retention (ZDR): Managed Agents, toolset included, is not eligible. The only exception is for self-hosted Managed Agents under Legacy ZDR.
* HIPAA: Managed Agents is not eligible. The status extends to all of its sub-features, the agent toolset among them.

**Scope.** The terms above attach to `/v1/agents`, `/v1/sessions` and `/v1/environments`. Any component that calls one of those endpoints inherits them, whether it defines an agent, runs a session or sets up an environment.

**Decision.** We proceed with Managed Agents and add transcript deletion to the service's cleanup work.